**Q: I'm drafting a help-center article for our app, which uses Sign in with Claude. Does removing the link always need one of our Console admins, or is there a screen I can point people to?**

People can do it themselves on claude.ai. Tell them to open **Settings > Account** and look under **External apps you signed in to with Claude**. Unlinking your app there ends its sign-in connection, the lasting link created when the user approved offline access.

Your article should warn that an unlink can't be undone. Linking again means signing in and approving offline access, which creates a new connection. The refresh token stops working at once, the access token within a few minutes, and the ID token stays valid until it expires, 10 minutes after issue. Sign in with Claude is in beta, so behavior can change.